**The third-party API logged a weird placeholder string instead of my key. What happened?**

*I assumed Managed Agents would either swap in the secret or remove the placeholder.*

It doesn't remove it. With a vault `environment_variable` credential in Claude Managed Agents (beta), the sandbox holds an opaque placeholder in place of the secret. If that placeholder sits in a request location that is disabled, it is not substituted and not stripped, and the service receives the literal string.

There are two possible causes:

1. The location (header or body) is turned off in the credential's `injection_location`.
2. The destination host isn't covered by `allowed_hosts` in the credential's `networking`.

Find where in the request the placeholder appeared and compare that with the `header` and `body` values, then compare the hostname with the host list.